**Moved and deleted Claude Academy enrollments**

A Claude Academy enrollment, the record of a member's sign-up for a course, can be moved by the member from a personal account to your organization. After the move it counts toward your organization, which is the condition for a current member's enrollment to be listed by the Admin API. An enrollment is deleted when the member deletes their Claude Academy data or their Claude account.